# Worked example: three chart folders, three verdicts

The function `verify_charts()` is the last check in the step-by-step workflow of Task 4 of the initiating-coverage skill, found in the equity-research plugin of Anthropic's financial-services repository. It looks for these four mandatory files, which are also counted among the 25 required charts:

```python
mandatory_charts = [
    'chart_03_revenue_by_product_stacked_area.png',
    'chart_04_revenue_by_geography_stacked_bar.png',
    'chart_28_dcf_sensitivity_heatmap.png',
    'chart_32_valuation_football_field.png'
]
```

Two of the four come from the seven required valuation charts: the DCF (discounted cash flow) sensitivity heatmap (chart_28), DCF valuation waterfall (29), trading comps scatter plot (30), peer multiples comparison (31), valuation football field (32), price target scenarios (33) and historical valuation multiples (34).

**Folder A** holds 27 chart PNG files, but the football field was never saved. The total is inside the 25–35 range, yet a mandatory file is missing. The function prints "VERIFICATION FAILED - Review missing charts".

**Folder B** contains all four mandatory files and every other required chart except the DCF waterfall, with no optional charts. The waterfall is required but not mandatory, so the first check finds nothing missing. The total is 24, below the minimum, and the verdict is the same failure message.

**Folder C** has all 25 required charts, and one of the first five files listed is 38 KB. A chart saved at 300 DPI should exceed 50 KB, so the size check warns that the file may be low resolution. That warning plays no part in the verdict. With four mandatory charts present and a count of 25, the function prints "VERIFICATION PASSED - Ready for Task 5". Had the 38 KB file fallen outside the five sampled files, no warning would have appeared.